**Decision guide: what did this Security posture attestation save change?**

Each `org_security_control_attestation_updated` activity in the Compliance API's Activity Feed has an `action` field describing what happened to the organization's attestation for a security control. Use it with `status`, the attestation's value, and `previous_status`, the value before the change.

- **If `action` is `attested`,** the control had no attestation and now has one.
- **If `action` is `cleared`,** a person removed the attestation.
- **If `action` is `renewed`,** someone saved the same value again, and `status` equals `previous_status`. This action also covers a same-value save after a lapse, which is not recorded as `attested`.
- **If `action` is `changed`,** the save normally used another value. Check the date as well: through October 23, 2026 (UTC), a same-value save could also be recorded as `changed`. Such an activity has a `created_at` on or before that day and matching `status` and `previous_status`.
- **If `action` is `lapsed`,** no person ended the attestation. The check result or the control's current value no longer matches what the attestation was saved against, which can happen without any setting change, as when Anthropic rewords the value. The two status fields match, `status` shows the value that ended, and the activity may trail its cause.

**Was only the comment edited?** The feed cannot answer that. Comments saved with an attestation are not recorded, and nothing marks that one exists. Editing a comment requires a new save, and the feed records it just like any other same-value save. A `renewed` activity, or a same-value `changed` activity dated on or before October 23, 2026 (UTC), may therefore be a comment edit or a plain repeat save.